Programmatic processing of an MCP tool's result calls for data that is complete and structured, with every available field and all metadata included, and with field names and types kept consistent. The mcp-builder skill's Node/TypeScript guide in anthropics/skills, which serves only projects that already depend on v1 of `@modelcontextprotocol/sdk`, sets these three requirements for its JSON response format.